Parallel subagents launched from a single assistant turn share one `tool_use_id` on their `tool_progress` messages in the TypeScript Agent SDK. If an app keys its retry display on that value, one subagent's progress can wipe the indicator of another subagent that is still backing off after an API error. An indicator rendered from `subagent_retry` (Agent SDK v0.3.214 or later) needs an identifier that differs for each subagent, and the field that provides one is `parent_tool_use_id`.

```typescript
if (message.type === "tool_progress" && message.subagent_retry) {
  const key = message.parent_tool_use_id; // not message.tool_use_id
  console.log(key, message.subagent_retry.attempt);
}
```